December 14, 2026 is the date to plan around if code in an agent's cloud sandbox talks to the Claude API. Many calls that are classed as failing from such a sandbox still go through before then, so a working call today is not proof that it is unaffected. Move those calls elsewhere before the date arrives. The rule concerns `limited` cloud sandboxes in Claude Managed Agents, the beta feature that uses the `managed-agents-2026-04-01` header.